What level applies when a Claude API request says nothing about effort? It depends on the model: `medium` for Claude Haiku 5.5, Claude Sonnet 5.6 and Claude Opus 5.6, and `high` for Claude Sonnet 4.6 and Claude Fable 5.2. All five support the effort parameter, whereas any model listed without such a value does not. The specification that records this value is called default effort.